"Silent invalidator" names the cause when repeated Claude API requests have what should be an identical prefix yet `cache_read_input_tokens` stays at zero. Prompt caching is a prefix match on the exact bytes of the rendered prompt, so a timestamp or a reordered JSON key is enough to break it. Diffing the rendered prompt bytes of two such requests exposes the difference responsible.